While auditing dependencies for a library-catalog chatbot, a maintainer moves the project's Claude API package to version 1.0. She had assumed that the familiar `httpx` library sat underneath it, and she is unsure which type the client's timeout setting now uses.

Since version 1.0, the `anthropic` Python package is built on `httpx2`, not `httpx`. These are separate packages. The SDK's own timeout class follows the change: `anthropic.Timeout` is `httpx2.Timeout`. Code that uses the SDK's name therefore already gets the right type:

```python
import anthropic

client = anthropic.Anthropic(
    timeout=anthropic.Timeout(60.0, read=5.0, write=10.0, connect=2.0),
)
```

The distinction matters in her audit because an object from the `httpx` package, such as `httpx.Timeout`, is rejected or fails at request time on these versions. Where the chatbot imports the HTTP library directly, the line should read `import httpx2 as httpx`.